The playground skill's diff review template in anthropics/claude-plugins-official styles four line types. `context` has a transparent background, default text and a space prefix. `addition` has a green tint (#dafbe1 light, rgba(46,160,67,0.15) dark), green text (#1a7f37 light, #7ee787 dark) and a `+` prefix. `deletion` has a red tint (#ffebe9 light, rgba(248,81,73,0.15) dark), red text (#cf222e light, #f85149 dark) and a `-` prefix. `hunk-header` has a blue tint (#ddf4ff light), blue text (#0969da light) and an `@@` prefix.